**Sorting a pile of instructions**

Jonas, a freelance web developer, has one long note for Claude Code that mixes build commands, a rule about never touching generated files, a vendor's API docs and his release steps. He isn't sure where each piece should live.

Claude Code offers two homes that load differently. CLAUDE.md loads automatically in every session and cannot trigger workflows. A skill, a markdown file of knowledge or instructions, loads on demand and can trigger a workflow when you type `/<name>`.

What Claude should always know goes in CLAUDE.md: coding conventions, build commands, project structure and "never do X" rules. Jonas puts his build commands and the generated-files rule there. Reference material needed only sometimes (API docs, style guides) and triggered workflows (deploy, review, release) go in skills, so the vendor docs and the release steps each become one.